An office manager at a small landscaping firm is writing a setup message for the crew leads, who all have iPhones. He wants them to install Claude on their phones, but he would rather not ask a dozen people to type a search term and pick out the right result.

Claude for iOS, the Claude app for iOS devices, has an App Store listing that opens directly from a link, so searching is optional. He can paste this address into the message:

https://apps.apple.com/us/app/claude/id6473753684

Each crew lead opens the link, lands on the listing, and selects "Get" to begin the download. Anyone who prefers to search can look for "Claude by Anthropic" in the App Store instead. The message should also mention that the app supports iOS 18.0 and above.